Redrawing is how Claude updates a grant options chart in a Claude.ai chat once the user reports a change. An example message is: "I submitted the R03 yesterday. Redraw with that one marked as in-progress and re-rank what's left." Claude responds with a new version of the chart in which the submitted grant has moved to in-progress and the remaining dots have been re-ranked.